**Q: None of our Message Batches items fail, even with edited histories. Does that mean our transcripts pass Claude's preserved-thinking check?**

It doesn't show that. The check verifies that each thinking block matches the conversation that produced it, on models such as Claude Fable 5.1 and Opus 5.5+. A request field that takes `drop_block` or `error` controls what happens on a mismatch. While that field is unset, the Message Batches API never fails an item on this check. It drops the failing blocks or, on some models, can let them through. It also sends no diagnosis header, so that clue to the cause is absent. If you want batch items with mismatched history to fail, set `"error"` explicitly.